**Q: I figured the DocSend integration for Claude was really just for startups raising money and deal teams. Is there anything in it for a financial services firm?**

It is broader than that. The Claude marketplace listing for the DocSend connector names financial services as a supported workflow alongside M&A, fundraising and sales. For financial services, it lists managing sensitive client and stakeholder workflows, controlling access to shared materials, monitoring engagement, and quickly answering questions about your DocSend data. An advisor could, for instance, ask Claude who has viewed a set of shared materials or ask it to change access to them. The connector links Dropbox DocSend to Claude, accepts requests in natural language, and respects the access controls already set in your account.